# Two briefs, two agents: a side-by-side comparison

Two requests reach a developer who builds on Claude Managed Agents (beta `managed-agents-2026-04-01`) with cURL.

| | Brief A | Brief B |
|---|---|---|
| Wording | "A coding helper for whatever comes up" | "Search the web for articles on a topic and read them" |
| Does the description need the web? | No, it is open-ended | Yes |
| `web_search` | `false` | `true` |
| `web_fetch` | `false` | `true` |

The test is the job as described. Each web tool in the `agent_toolset_20260401` toolset has its own `enabled` flag inside the `configs` array, and the flag becomes `true` only when the stated work requires the web. Brief A might someday benefit from a search, but a general-purpose job keeps both flags off, and its requester is told how to switch them on.

Here is the agent for Brief A. `HEADERS` is a bash array of `-H` options for `Content-Type: application/json`, `x-api-key`, `anthropic-version: 2026-10-21` and `anthropic-beta: managed-agents-2026-04-01`.

```bash
curl -X POST https://api.anthropic.com/v1/agents \
  "${HEADERS[@]}" \
  -d '{
    "name": "Coding Assistant",
    "model": "claude-opus-5-6",
    "tools": [
      {
        "type": "agent_toolset_20260401",
        "default_config": { "permission_policy": { "type": "auto" } },
        "configs": [
          { "name": "web_fetch", "enabled": false },
          { "name": "web_search", "enabled": false }
        ]
      }
    ]
  }'
# -> { "id": "agent_abc123", ... }
```

Brief B's agent changes the two `false` values to `true`. What the two share is the layout: under this beta, `model` and `tools` sit directly in the request body next to `name`, and a `system` prompt would sit at the same top level. Both also use the `auto` policy, under which a tool call can pause for approval; a run that nobody watches answers `deny`, and answering `allow` to every pause is never right.